**Can I show Claude what a good summary looks like instead of describing the format?**

Yes. The technique is called multi-shot or few-shot learning: you append examples of summarized documents to the prompt, which can help Claude understand what you're looking for and give the output more structure. The Claude Cookbook summarization guide adds 3 examples, each pairing an original document with its summary in XML tags. The first appears in the Python prompt string like this:

```
<example1>
<original1>
{document1}
</original1>
<summary1>
{sample1}
</summary1>
</example1>
```

Examples 2 and 3 follow the same shape. The format of the request stays essentially the same as in the basic bullet-point approach, still calling `claude-sonnet-5-5`. The only other addition is the instruction "Do not preamble."